**Do I have any say over when Claude reaches for a tool, or do I just register it and hope?**

*Hobby project, a recipe bot with a unit converter. Loving it so far, but I feel like a passenger.*

You have a say. On Claude Platform, controlling when Claude calls your tools is one of three parts of defining tools. The other two are specifying each tool's schema and writing an effective description. For your unit converter, that means a schema for its inputs, a description of what it does, and a decision about when it gets called. If you use the Python SDK's tool runner (beta), you define tools with the `@beta_tool` decorator, using type hints and docstrings. With the async client, use `@beta_async_tool` and `async def` instead.